A wildlife ecologist has thousands of camera-trap photos and wants to train a system that recognizes the animals in them. She already works with Claude and would like a tool that deals with both the image collection and the model built on it.

The Claude plugin marketplace lists a plugin called FiftyOne for this kind of work. Its purpose is building high-quality datasets and computer vision models, and it does so with FiftyOne, the open-source platform by Voxel51. The listing names visualizing datasets, analyzing models and finding duplicates among its uses, which match both halves of her project: the photos and the model. After installing the plugin, she asks for what she needs in natural language. For dataset operations, the FiftyOne MCP Server (`fiftyone-mcp`) has to be running.